**Q: How do I get the access token for a Zoom WebSocket connection?**

Send a POST to `https://zoom.us/oauth/token` using your Server-to-Server OAuth app's credentials. As the WebSockets skill in the Zoom plugin for Claude shows, the body is form-encoded (`application/x-www-form-urlencoded`) with `grant_type=account_credentials` and your `account_id`. The `Authorization: Basic` header carries `CLIENT_ID:CLIENT_SECRET` encoded in base64. The token comes back in the response's `access_token` field.

```javascript
const axios = require('axios');

async function getAccessToken() {
  const credentials = Buffer.from(`${CLIENT_ID}:${CLIENT_SECRET}`).toString('base64');
  const response = await axios.post(
    'https://zoom.us/oauth/token',
    new URLSearchParams({
      grant_type: 'account_credentials',
      account_id: ACCOUNT_ID
    }),
    {
      headers: {
        'Authorization': `Basic ${credentials}`,
        'Content-Type': 'application/x-www-form-urlencoded'
      }
    }
  );
  return response.data.access_token;
}
```